**I assumed the SDK would trace my custom tool automatically in a Claude Managed Agents session, but there's no span for it. Why?**

When your own code runs a custom tool, the SDK isn't the one executing it, so the tool gets only the OpenTelemetry span you create. Wrap the call yourself. In this Python example, `tracer` is your OpenTelemetry tracer, `call` is the `agent.custom_tool_use` event, and `get_latest_version` is your function:

```python
with tracer.start_as_current_span(
    f"run_tool {call.name}",
    attributes={
        "gen_ai.operation.name": "execute_tool",
        "gen_ai.tool.name": call.name,
        "gen_ai.tool.call.id": call.id,
        "anthropic.session.id": session.id,
    },
):
    output = get_latest_version(**call.input)
```

These attributes copy the SDK's convention, so the span lines up with tool-runner spans in dashboards. Alternatively, the `client.beta.sessions.events.tool_runner()` helper runs tools for you and emits `anthropic.custom_tool_use <name>` spans. Tracing is in beta, and names can change.